**Q: We moved our ticketing MCP server to a public host last quarter. I was about to request the MCP tunnels preview so Claude can call it. Right next step?**

No, that server doesn't call for a tunnel. MCP tunnels give Claude a path to Model Context Protocol (MCP) servers inside a private network. When a server is already reachable from the internet, as your ticketing server now is, connect to it directly. You can do that with the Messages API MCP connector, the Claude Managed Agents MCP connector, or a custom connector in claude.ai.

The research preview on Claude Platform becomes relevant if you have a server that can't have a public endpoint, or if you can't allow inbound traffic from Anthropic's IP addresses.